**Right-aligned mono figures and hairline dividers**

Numbers and identifiers in a tabular listing on a Claude for Manufacturing page sit against the right edge of their cells and use the monospace token `--font-mono`. Thin hairline rules divide the rows in place of a heavy grid, and the whole element is enclosed in a `.table-scroll` wrapper:

```html
<div class="table-scroll">
```

Those three requirements define the table component in the plugin's shared artifact style guide, `shared/artifact-style.md`.